**Audience of AI Fluency for Scientists**

AI Fluency for Scientists, a beta course on Claude Academy, is written for working scientists in the life sciences. It addresses three kinds of researchers: those at the bench, those who do computational work, and those in clinical roles. Learners need no AI experience before starting the course.